**I thought nothing in the Compliance API worked until the parent organization enabled it. Our linked Console org has Enterprise Frontier Safeguards. Is that right?**

Not in your case. While the parent's Compliance API is off, a linked Claude Console organization with Enterprise Frontier Safeguards can use four features, and only with a credential restricted to that organization:

| Feature | Endpoints |
| --- | --- |
| Activity Feed, including Access Transparency events | `GET /v1/compliance/activities` |
| Transparency log | Under `/v1/compliance/transparency_log/` |
| Safety Cases and Safety Notices | Under `/v1/compliance/review/cases` and `/v1/compliance/review/notices` |
| Flagged messages | `GET /v1/compliance/review/items/{item_id}` |

All other Compliance API endpoints, such as those for users, groups, roles, chats, files, and projects, return an error. Reading a flagged message takes an access token instead of a key.